The B12 Website Generator extension for Claude needs two pieces of information from the user before it can create a website. The first is a name for the project or business. The second is a description of that project or business, covering matters such as its goals and structure. Both the name and the description are required.